**I sent a `user.message` to a Managed Agents session and `processed_at` is `null`, yet my custom tool result came back with a timestamp straight away. Did the message fail?**

A `null` there doesn't signal failure. In Claude Managed Agents, `processed_at` is the timestamp set when an event finishes processing. For events you send, it stays `null` as long as the event is waiting in the queue behind earlier ones.

Three event types behave differently: `user.define_outcome`, `user.custom_tool_result` and `user.tool_result`. These are processed on receipt, so the echo you get back already has `processed_at` filled in. That explains the difference you saw: the tool result was handled on arrival, while the message was still queued.